Code that relies on the `high` default effort of Claude Opus 4.8 gets a `medium` default on the Claude API after moving to the current Opus model, where adaptive thinking is always on. The 1M-token context window and 128K max output stay the same. Prices per million tokens drop from $5 input and $25 output to $4 and $20, and the reliable knowledge cutoff moves from Jan 2026 to Oct 2026. The newer model is Claude Opus 5.6.